**What Claude found**, **From the transcript** and **What to do** are the labels inside an expanded risk detection finding in Claude Managed Agents. The first gives a description of the act. The second presents the evidence for it. The third carries the recommended fix. An administrator expands the finding to read these three parts while investigating an agent that risk detection flagged.